**Authentication for `anthropic_beta_tunnel`**

The `anthropic_beta_tunnel` data source, which represents an MCP tunnel in the Anthropic Terraform provider, must be used with a workload identity federation token. That token needs one of two scopes: `workspace:manage_tunnels` or `org:admin`. Other credentials do not work here, because the API refuses both API keys and logins made with `ant auth login`. An MCP tunnel lets Anthropic reach MCP servers inside a private network.